**Alerting on failed PollWork calls**

*Runner poll failures, Claude Code self-hosted. PromQL?*

Load the sample rule `ClaudeRunnerPollErrors`. It watches for failing PollWork calls on a runner, the process that executes Claude Code cloud sessions on your hosts in a self-hosted environment (public beta, Team and Enterprise plans):

```yaml
- alert: ClaudeRunnerPollErrors
  expr: sum by (pod) (rate(claude_code_self_hosted_runner_poll_errors_total[5m])) > 0
  for: 2m
  labels: {severity: warning}
  annotations:
    summary: "Runner {{ $labels.pod }}: PollWork failing ({{ $value | humanize }}/s over 5m)"
```

The expression sums the five-minute error rate per pod, so the alert names the affected runner. Any rate above zero that lasts two minutes produces a warning. It sits in the `claude-code-self-hosted-runner` rule group, and the threshold is a starting value that you should tune for your fleet size and SLOs.